A spreadsheet at a bedtime-story app multiplies total tokens by a single rate, and the forecast keeps landing below the invoice. Parents type a short prompt, and Claude writes several pages in return.

The Claude API prices input tokens (what is sent) and output tokens (what Claude generates) separately. For three models, an output token costs five times an input token. Per 1M tokens, `claude-opus-5-6` charges $4.00 for input and $20.00 for output, `claude-sonnet-5-6` charges $2.00 and $10.00, and `claude-haiku-5-5` charges $0.10 and $0.50.

The spreadsheet needs two columns. On `claude-opus-5-6`, a 200-token prompt costs $0.0008 and a 2,000-token story costs $0.04, so nearly all the spend is output. Put another way, 400 generated tokens cost as much as 2,000 tokens of prompt on any of these three models.